**"Shared with me" tab and access management in Claude projects**

The "Shared with me" tab, on Claude Team and Enterprise plans, lists classic projects that other people have shared with the user. Email notifications alert a user when someone shares a project with them. On the other side, project creators manage access: they can modify permissions or remove access as needed.